**Who can pick a Claude model in Slack**

A person on a Free, Pro, Max or Ultra plan cannot select the model that Claude uses in Slack, and the same holds for third-party deployments. The ability requires a Team or Enterprise plan, because it is a feature of Claude Tag and those are the plans Claude Tag is available on. Even then, the models open to request depend on the user's organization.